**I'd like to try self-hosted Claude Managed Agents on my everyday work machine. The tools are sandboxed, so that's safe, right?**

Pick a different machine if yours has anything valuable on it. In the Docker Compose stack for self-hosted Claude Managed Agents, the workers do give each session its own sandbox container. Those containers still live on the Docker host, though, which means the agent's tools run on the very machine where you started the stack. For that reason, the stack should run on a machine that holds nothing you need to protect. Bear in mind as well that the Compose stack is a development setup; for production, Anthropic recommends the release's two Helm charts on Kubernetes.